An agent that quotes print jobs for a print shop has so far needed only shell commands inside its per-session container. Now it has to call the shop's own paper-price lookup, and the owner also wants saved notes synced differently from the default.

The image currently starts with `ENTRYPOINT ["ant", "beta:worker", "run"]`. In Claude Managed Agents self-hosted sandboxes (beta, header `managed-agents-2026-04-01`), two needs call for swapping this CLI entrypoint for an SDK entrypoint: serving custom tools from the sandbox, and using non-default memory sync settings for memory stores. The print shop has both.

An SDK entrypoint is a short program that constructs `EnvironmentWorker` and calls `handle_item()` in Python, `handleItem()` in TypeScript or `HandleItem()` in Go. The call reads the same `ANTHROPIC_*` variables that the spawn script already forwards, and the worker authenticates with the work item's secret, the credential that Anthropic issues for that session.